A freelance web consultant has taken on a dental practice whose site rarely shows up in search results, while a clinic across town ranks well. She needs to find out whether the cause lies in the words on the pages, missing topics or something technical.

The Marketing plugin for Claude offers `/seo-audit`, which runs a comprehensive SEO (search engine optimization) audit. The audit covers five areas: keyword research, on-page analysis, content gaps, technical checks and competitor comparison. Her three suspected causes fall under on-page analysis, content gaps and technical checks, and the rival clinic falls under competitor comparison.

She invokes it with:

```
/seo-audit
```

The command is meant for uses such as assessing a site's SEO health, which is her first task, and finding keyword opportunities, which helps her decide what the practice should write about next.